Pairing a built-in tool call with its outcome in a Claude Managed Agents session (beta, Claude API) comes down to matching two values. The call is recorded as an `agent.tool_use` event with its own `id`. The outcome of executing that tool is a separate event that repeats the call's id in a field named `tool_use_id`. That outcome event has the type `agent.tool_result`, and `GET /v1/sessions/{session_id}/events` returns it among the session's events.